**Legacy ZDR and the organization boundary**

Legacy zero data retention (Legacy ZDR), the arrangement under which Anthropic does not store prompts or responses at rest apart from legal and misuse exceptions, attaches to an individual organization. This holds on three platforms: the Claude API, Claude Platform on AWS, and Claude Models on Google Cloud (Anthropic managed). Each new organization needs the Anthropic account team to enable ZDR for it, as the arrangement does not extend automatically to other organizations under the same account.